Editing an earlier turn of a Claude Haiku 5.5 conversation makes its thinking blocks invalid. An application that rewrites history and also passes thinking blocks back to the Claude API is affected by this breaking change from Claude Haiku 4.5. To keep the blocks valid, add new turns only at the end and leave existing ones as they are; in other words, keep the conversation append-only.